**`mcp_server_url` as the field to check after an MCP authentication failure**

`mcp_server_url` records which MCP server a vault credential is for in Claude Managed Agents (beta). When an agent has declared a server and its calls still fail to authenticate, confirm that this field refers to the same server as the agent's `mcp_servers[].url`. Look for a different path, subdomain or non-default port, since each of those blocks the match. Host casing, a default port and a trailing slash can be ruled out, because both URLs are normalized before they are compared.